**Q: Writing unit tests for the tool dispatcher in the Python chatbot from Anthropic's customer support agent guide. What outcomes should I assert?**

There are two to cover, and the whole method is short:

```python
def handle_tool_use(self, func_name, func_params):
    if func_name == "get_quote":
        premium = get_quote(**func_params)
        return f"Quote generated: ${premium:.2f} per month"

    raise Exception("An unexpected tool was used")
```

For the success case, pass `"get_quote"` and a dict with `make`, `model`, `year`, `mileage` and `driver_age`. That dict stands in for `tool_use.input`, the arguments Claude supplies, and `**func_params` unpacks it into keyword arguments. The guide's stub returns 100, and the premium is formatted to two decimals, so expect `Quote generated: $100.00 per month`. For the failure case, pass any other name and assert that it raises "An unexpected tool was used".